`/reload-plugins` in Claude Code holds back when two conditions are both met: the reload would add or remove a plugin MCP server or the `LSP` tool, and that change would invalidate the prompt cache. Instead of applying the reload, Claude Code prints a line such as:

```text
This reload changes MCP tools (<server>) — your next message will re-read the whole conversation instead of using the cache. Run /reload-plugins --force to apply.
```

Adding `--force` makes the reload proceed anyway.